Claude for Work accounts, which belong to an organization's Team or Enterprise plan, come with information about data access and control. These details are shared with the member at the time the Claude for Work plan account is set up, so a member receives them at the start of using the account tied to the organization's plan.